**Our flow emits a format that the eval report's viewer can't display. How do I extend it?**

For the full report viewer used in Claude API eval hill-climbing, edit the `ArtifactView` component in `report/frontend/atoms.jsx`, then rebuild with `frontend/scripts/build.sh`. Be aware that these frontend sources are not extracted with the claude-api skill, so they won't be among the skill's extracted files. Before editing, check whether a prebuilt option fits. The viewer already previews the attachment kinds `image`, `svg`, `html`, `pdf`, `json` and `text`, and it shows anything else as a download chip. A custom build is for flows that need something beyond those.